Reorder recommendations, purchase orders and "should we restock" questions are the three kinds of task that should trigger one particular skill in StockPilot, the example inventory agent from Anthropic's Code with Claude 2026 Workshop W5. Those triggers sit in the skill's frontmatter `description`, next to a statement of its subject:

```yaml
description: How to decide whether and how much to reorder a SKU. Load this whenever a task involves reorder recommendations, purchase orders, or "should we restock" questions.
```

The only other frontmatter field is `name`, and its value is `reorder-policy`.